`tool_use_limit_reached_error` can report that the primary thread of a self-hosted Claude Managed Agents session made 500 tool-calling replies in a row. The error applies when no answer from a worker (the process that runs tools such as `bash`) or from a client came between those replies. An agent whose calls all go to MCP tools is an example of one that can get there. The limit of 500 can't be changed, and you continue the session by sending a `user.message`.